**Q: A coworker can read the documentation for self-hosted Claude Managed Agents and I can't. Is there a signup switch in the Claude Console that I'm missing?**

The self-hosted version of Claude Managed Agents is access-gated, and the way to request access is to contact your Anthropic account team. Since your coworker already gets in, first check whether you belong to a Claude Console organization that has been granted access. If you do, sign in to the Claude Console at https://platform.claude.com, switch to that organization, and reload the documentation page. If none of your organizations has access, send the request to your Anthropic account team.